**Q: I expected the cloud versions to wrap the payload differently. If I give a Managed Agents session a new name on AWS or Google Cloud, do I have to reshape the JSON?**

No. In Anthropic's examples for Update Session (`POST /v1/sessions/{session_id}`, Managed Agents beta), the request body is identical at `api.anthropic.com`, on Claude Platform on AWS and on Google Cloud (Anthropic managed):

```json
{
  "title": "Order #1234 inquiry"
}
```

The `title` field is the session's human-readable title. It is optional, takes a string or null, and has a minimum length of 1 and a maximum of 500. No project, region or workspace value appears in this body. Those details are in the URL or the headers, which is where the three platforms differ, along with authentication.